SEP-2322, the Model Context Protocol (MCP) proposal for Multi Round-Trip Requests created on 2026-02-03, also specifies the subset of client requests on which a server can send a server-initiated request, meaning a request from server to client such as an elicitation. That subset is a reduced scope compared to the MCP spec at the time of the proposal. The narrowing is itself a breaking change, separate from the breaking change of replacing how server-initiated requests are sent.